# Code review: a container runner for the TypeScript Agent SDK

The change starts the Claude Code CLI through a custom function for the `spawnClaudeCodeProcess` option and defines a thinking setting for Claude Opus 4.7.

```typescript
import { spawn } from "node:child_process";

const thinking: ThinkingConfig = { type: "adaptive" };

function spawnCli({ command, args, cwd, env, signal }: SpawnOptions) {
  signal.addEventListener("abort", () => console.log("user cancelled"));
  return spawn(command, args, { cwd, env });
}
```

**Return value: approved.** The SDK describes the process with the `SpawnedProcess` interface (`stdin`, `stdout`, read-only `killed` and `exitCode`, `kill(signal)`, and `on`/`once`/`off` for `"exit"` and `"error"`). `ChildProcess` meets it without a wrapper.

**`signal` never reaches `spawn()`.** Change the options to `{ cwd, env, signal }` so the process stops after an aborted query. Since this runner is meant for containers, it also has to tear the container down when the signal fires or the process exits. A VM needs the same treatment.

**The cancellation log will be late.** After `Options.abortController` aborts, the SDK closes stdin to let the CLI shut down cleanly, then aborts `SpawnOptions.signal` up to about two seconds later, or up to seven on Windows. Attach this listener to our own `Options.abortController.signal` from the enclosing scope instead.

**No thinking text will come back.** The API default for `display` is `"omitted"` on Claude Opus 4.7 and later, so add `display: "summarized"`. If we move to Opus 4.6, Sonnet 4.6, Haiku 4.5 or earlier on a provider such as Amazon Bedrock or Google Cloud's Agent Platform, Claude Code won't pass `display` for the models it recognizes, and their default applies.

**Choice of form.** `"adaptive"` (Opus 4.6+) leaves the timing and amount of reasoning to the model. `{ type: "enabled", budgetTokens }` fixes a budget, and `{ type: "disabled" }` works only where the model and provider allow it. Any of them takes precedence over the deprecated `maxThinkingTokens`.